**Q: I fixed history rewriting in our support chat and the break count dropped to zero. Does that cover the nightly agent job on the same API key?**

No. For preserved thinking (the Claude API's check that replayed `thinking` blocks still match the system prompt, tools and earlier messages), an interactive chat path and a background agent loop are different harnesses, even when they share one key. The key says nothing about how each path assembles `system`, `tools` and `messages`; the nightly job might trim old tool results while the chat never does. List your traffic classes at the start, then give each one its own break profile (which conversations break, and at which turn), its own fixes and its own validation. A zero for chat validates chat only.